A policy adopted after the alleged conduct has no place among the policies an investigation memo cites. To be included, a policy must have been in force when the conduct allegedly occurred and must bear on the issues investigated, and the memo has to identify its version. These limits define the Relevant Policies section of the memo template used by the internal-investigation skill, in the employment-legal plugin of Anthropic's claude-for-legal repository.